Dashboards is the capability of the Sumo Logic plugin for Claude that manages operational dashboards in a connected Sumo Logic environment. It covers four actions, which are creating, retrieving, listing and updating dashboards, and the plugin has one tool for each action, shown here in that order:

```
dashboards___createDashboard
dashboards___getDashboard
dashboards___listDashboards
dashboards___updateDashboard
```